Storage cost in a metrics backend rises when datapoints carry high-cardinality values, meaning attributes with many distinct values. This matters for Claude Code's OpenTelemetry export because custom labels from `OTEL_RESOURCE_ATTRIBUTES` go, unless you change the default, onto metric datapoints and events as well as into the OTLP resource block. To confine them to the resource block, give `OTEL_METRICS_INCLUDE_RESOURCE_ATTRIBUTES` the value `false`:

```bash
export OTEL_RESOURCE_ATTRIBUTES="department=engineering,team.id=platform,cost_center=eng-123"
export OTEL_METRICS_INCLUDE_RESOURCE_ATTRIBUTES=false
```